**Q: As an admin, which organization-level hooks actually run in Claude Code cloud sessions? We use Anthropic-hosted environments and are evaluating self-hosted ones.**

In an Anthropic-hosted environment, Claude Code runs the hooks defined in your organization's server-managed settings. Some sessions don't receive those settings, with Claude Tag sessions as one example.

A self-hosted environment, which runs cloud sessions on compute your organization operates, adds two more sources. Claude Code also runs hooks that the operator seeded from the runner host's `~/.claude/`. It runs the hooks in the runner image's managed settings file too, provided that file is one of the managed sources Claude Code applies. SessionStart hooks in a user's own `~/.claude/settings.json` stay on that user's machine.